A freelance developer named Tomasz has added video calls to a yoga studio's mobile app. When a student taps the button to enter class, the attempt fails at once, and Tomasz needs to know what to inspect.

His app uses the Zoom Meeting SDK for React Native, and the failing call is `joinMeeting`. The React Native troubleshooting guide in the Zoom plugin, part of Anthropic's knowledge-work-plugins GitHub repository, lists three checks for a `joinMeeting` call that fails immediately:

1. Validate the meeting number format and the password.
2. Confirm that SDK initialization succeeded first.
3. Check the validity window of the JWT (JSON Web Token).

Tomasz therefore compares the meeting number and password his app sends against the real ones, confirms that initialization succeeded before the join call ran, and checks that the JWT is within its validity window.